**Can my dbt metadata improve Claude's SQL?**

*We've documented our models in dbt for years. Which parts are worth passing to Claude for natural language querying?*

Much of it is relevant. For teams that manage data with tools like dbt, the Claude Cookbook guide "Text to SQL with Claude" (September 23, 2024) suggests including details from the data catalog in the prompt, in addition to the database schema. It names five kinds of detail:

- table overviews from dbt `.yml` files
- column explanations, including calculations or business rules
- table relationships and data lineage
- data quality checks and expectations
- update frequency, for time-sensitive queries

The guide says to include the relevant details, and it presents this as added prompt context that can help Claude generate better queries. Its notebook shows no code for this step.